**Q: Could Anthropic's buying agent ever do more than wait for website visitors?**

Possibly, according to Carl Johnson, a sales development leader at Anthropic. He wrote on September 30, 2026 that customers were discovering the buying agent, a Claude-powered chat agent for prospective buyers, on Anthropic's website. The agent runs on Claude Managed Agents (beta), which supports scheduled runs. Johnson said that this capability gives the sales team a path to explore other types of customer engagement. He listed that flexibility to support more use cases among the reasons for choosing the platform, and he presented it as a direction to explore.